Every time a customer of a wedding-seating planner complains, the developer writes another throwaway script to look up recent jobs and print one of them. The scripts folder keeps growing.

For Claude Managed Agents, this kind of inspection is typically done from a terminal with the `ant` CLI rather than from application code:

```sh
ant beta:sessions list --transform '{id,title,status,created_at}' --format jsonl
ant beta:sessions retrieve --session-id "$SID"
ant beta:sessions:events stream --session-id "$SID" --format yaml
```

The first command lists sessions, trimmed to four fields and printed as JSON lines. The list is paginated. After finding the customer's job by title, the developer puts its ID in `SID`. The second command fetches that single session, and the third shows its events live while the agent works.